The Terraform setup file for customer-owned storage on Amazon S3, part of Enterprise Frontier Safeguards (beta), creates your bucket, its KMS key, and the IAM roles that Anthropic uses. It comes from the Claude Console's **Connect storage** dialog and needs Terraform 1.5 or later with version 5 or 6 of the AWS provider. A successful apply ends with `Apply complete!` and lists its outputs, including the bucket's name, its region, and the key's ARN.